A sports news site measures how long its agent takes to draft match recaps by reading the time header on each incoming notification. Some drafts appear to take longer than they did, always when the first delivery had failed.

The `webhook-timestamp` header on a Claude Managed Agents webhook times the delivery attempt, and it is re-stamped on every attempt. That design lets retries pass the freshness check in the SDK's `client.beta.webhooks.unwrap()`, which rejects payloads more than about five minutes old. It also means a retried event shows a later header time than the moment it describes.

The time the event occurred is in the payload's top-level `created_at` field:

```json
"created_at": "2026-03-18T14:05:22Z"
```

The site should compute durations from `created_at` and pass the headers to `unwrap()` untouched for signature verification.